After leaving a binder design session to run unattended, a protein engineer returns to a tidy write-up and cannot tell whether the quality checks changed any decisions or were only described afterwards.

The Binder Gauntlet guide, from Anthropic's anthropics/life-sciences repository, says that in a good run the checks steered the work. Two places show it. First, the validation dossier (`dossier.md`) has entries under its "set aside" heading, which lists rejected candidates and why. Second, `report.md` says which candidates Claude dropped or redesigned mid-run because of an interface liability, a hydrophobic free face, a self-association hit or a failed monomer refold.

The guide also covers the weaker case. If Claude wrote the dossier only after the final pick, the dossier should say that too, so the engineer knows when the checks were written up.